User activation is the middle step of the "User and Meeting Creation Chain" guide in the Zoom plugin (anthropics/knowledge-work-plugins), sitting between creating a Zoom user and creating that user's meeting. The guide offers three options for it. Option A polls `GET /users/{userId}` until the status is `"active"`. Option B listens for the `user.activated` webhook. Option C creates the user with the `autoCreate` action, which auto-activates the account.